An accountant driving through San Francisco passes a sign promising a much shorter working week and wonders who is behind it and what they mean.

Genspark, the AI workspace company, put its bet on a billboard along US-101 in San Francisco: a three-day work week. The premise is that AI can handle busywork such as aligning slide bullets, building pivot tables and formatting documents, so that people can spend time on what they actually value.

Co-founder and CTO Kay Zhu tied it to Claude Code, Anthropic's agentic coding tool. "We want to bring the Claude Code experience that software engineers have to all white-collar workers," he said. His reason: "The distribution is super uneven. Some people experience the latest capability and their lives change totally. A lot of people haven't experienced that yet. We want to accelerate that transition."